Finding the crypto market's top movers, spotting anomalies in open interest (OI) and following smart-money signals from top traders are three tasks that Claude can carry out with one read-only OKX connector. The connector belongs to a plugin in the Claude marketplace named OKX-Global-ATK-Simple.